# Reference note: vector sizes across Voyage AI embedding models

The embedding dimension is the count of numbers in each vector that a model returns. Developers who pair Claude with Voyage AI by MongoDB meet three patterns, and the table shows text and multimodal models that illustrate each.

| Pattern | Models |
| --- | --- |
| 1024 by default, or 256, 512, 2048 | `voyage-4-large`, `voyage-4`, `voyage-4-lite`, `voyage-3-large`, `voyage-3.5`, `voyage-3.5-lite`, `voyage-code-3` |
| 2048 by default, or 256, 512, 1024 | `voyage-4-nano` |
| 1024 only | `voyage-finance-2`, `voyage-law-2`, `voyage-multimodal-3` |

The first row spans two generations. `voyage-4-large`, the best for general-purpose and multilingual retrieval quality, follows `voyage-3-large`. `voyage-4`, which balances quality and efficiency, follows `voyage-3.5`. `voyage-4-lite`, optimized for latency and cost, follows `voyage-3.5-lite`. The remaining entry, `voyage-code-3`, is the predecessor of `voyage-code-4`.

The second row holds the exception to the 1024 default. `voyage-4-nano` is an open-weight model under the Apache 2.0 license. You download it from Hugging Face and run it yourself, because the Atlas Embedding and Reranking API does not serve it.

The third row offers no choice of size, and all of its models are previous-generation. `voyage-finance-2` targets finance retrieval and retrieval-augmented generation (RAG), and `voyage-law-2` does the same for legal material. `voyage-multimodal-3`, which preceded `voyage-multimodal-3.5`, vectorizes interleaved text and content-rich images such as screenshots of PDFs, slides, tables, and figures. It is called with `multimodal_embed()` rather than `embed()`.

Context length is 32,000 tokens for every model in the table except `voyage-law-2`, whose context length is 16,000.